Pruning by incumbent cost is the rule in the model × effort walk that leaves expensive Claude configurations unrun. After some pairing of model tier and effort passes the quality floor and becomes the incumbent, only cells projected to cost less get probed. In the replay of a measured frontier-hard migration, the rule drops the mid tier's high-effort cell with no eval spend, whereas the actual program paid real money to find it priced above the incumbent. A pruned cell is deferred rather than deleted, and it is re-admitted if cost projections recalibrate.